The database layer of a family-history research assistant skips anything blank when it saves a reply, and a router sends overflow traffic to an older model. The assistant is moving to Claude Fable 5.2, and its developer is checking both habits.

The first must change. Responses from Claude Fable 5.2 can include `thinking` blocks, which carry the model's reasoning, and the Messages API conversation should return each one unchanged on every turn, including the empty ones. The save routine therefore stores and resends them as received.

The router can stay, with a known consequence. Claude Fable 5.1 can't read Claude Fable 5.2's thinking blocks, so a conversation handed to it runs without them. The API drops those blocks, the request succeeds, and the dropped input tokens aren't billed. Cost and latency can rise on the first turn after the switch.